**Q: Do I have to wrap the Managed Agents work poller in my own retry-and-sleep loop? I never set `blockMs`, and I have no idea how long a poll waits.**

No wrapper is needed. The work poller for self-hosted environments (Managed Agents, beta) polls again automatically each time a poll returns. With nothing set, each poll is a 999ms long-poll, meaning it waits up to 999 milliseconds for work to arrive.

To change the wait, set `blockMs` in TypeScript (`block_ms` in Python, `BlockMs` in Go). The unit is milliseconds, and the value must fall between 1 and 999, so the default is already the maximum and 1000 is out of range. If you want a non-blocking check instead, pass `null` in TypeScript, `None` in Python, or `param.Null[int64]()` in Go.